Reviewing a pull request for an internal note-taking bot, Fatima wants a quick count of how many handler functions the sign-in and meeting listeners should contain.

The zoom-meeting-sdk-windows skill, part of the partner-built Zoom plugin in Anthropic's knowledge-work-plugins repository, gives the count for one release: Zoom Meeting SDK for Windows v6.7.2 requires 6 auth methods plus 9 meeting methods to be implemented. These are virtual methods, and the skill says every one must be implemented.

Those numbers apply to v6.7.2. The skill warns that different SDK versions have different requirements, so Fatima first confirms which version the project uses. If it is another version, the skill suggests verifying the required methods from the headers:

```bash
grep "= 0" SDK/x64/h/*.h
```

The skill's Interface Methods guide, `references/interface-methods.md`, is its lookup document for required virtual methods.